The trust-and-safety lead of a companion-chat app built on Claude wants her team told automatically whenever an enforcement action lands on one of the organization's user profiles. A developer's first idea is a scheduled script that keeps checking for changes.

Claude Platform offers a push mechanism instead: **organization webhooks**. A webhook endpoint is an address that the developer runs to receive event notifications. With organization webhooks, the organization registers such endpoints for events about enforcement actions on its user profiles, and the receiving service can pass each event on to the team's chat or ticket queue.

This feature is distinct from the Compliance API, which retrieves audit and activity data for the organization on request. For being notified about enforcement actions on user profiles, organization webhooks are the match.